**Nearly $6 saved per session on an Opus-class agent**

The distance from $6.93 USD down to $1.02 USD is what repeated context was worth in Anthropic's Claude Opus 5.5 triage sessions. The higher amount was not a separate run: it is the recorded tokens re-priced as if no input had been cached. Effort was the default, `medium`, and turns were not paused. The 85% reduction, or 6.8 times, is attributable to the Claude API's prompt caching at the 5-minute duration.